# Troubleshooting: a program data visualization project with Claude has stalled

**Symptom.** A nonprofit asked Claude for dashboards on every program and for every stakeholder group in one push. The team now has more files than it can keep current, and people are talking about dropping the project.

**Likely cause.** The scope was too wide at the start. Organizations that try to visualize everything simultaneously often give up once the work becomes overwhelming. This is a common pitfall in turning program spreadsheets into charts, dashboards and presentations.

**Fix 1: cut back to one dashboard.** Choose the program or campaign that matters most to the organization, and keep a single dashboard for it. Treat that dashboard as the first step of a gradual build.

**Fix 2: name one primary audience.** Different stakeholders care about different data stories. Decide who the main reader is before finalizing the visuals, and stress the metrics that speak to that reader's priorities.

Suppose the main reader is the board. Board members want to see financial health and risk indicators, so those belong at the front. A narrower request to Claude could read:

> Using the uploaded data file, make one Excel dashboard for our Diabetes Prevention Program only. The primary audience is our board. Emphasize financial health and risk indicators.

**Check before retrying.** Confirm that code execution and file creation is enabled in settings, since Claude relies on it to build working Excel dashboards. Also confirm that the upload is an XLSX or CSV file containing the measurements that the chosen audience cares about.